An independent statistician should be able to carry out a trial's formal interim analyses from the protocol's instructions, which therefore have to be complete and unambiguous. Where statistical rules could stop enrollment in the whole study or part of it, for safety or futility for example, the techniques and their operating characteristics should be described. That standard comes from Section 9.4.6, Planned Interim Analyses, in the FDA clinical protocol template of Anthropic's anthropics/healthcare clinical-trial-protocol skill.